**Q: Am I right that Claude Code sometimes starts subagents without my asking for them?**

Yes. Anthropic's April 2026 guide says Claude Code often spawns subagents on its own to handle assigned tasks. A subagent is a self-contained agent with its own context window that returns only the relevant results to the main conversation. Users have two further options. They can direct subagent use explicitly, for instance with a request like "Have a separate agent review this code for security issues." They can also define reusable specialists, called custom subagents, that Claude delegates to automatically.